# Worked example: a full Tres Finance commit for Acme Labs

A user of the TRES Finance plugin for Claude Code has uploaded wallets and wants a commit, the Tres Finance job that collects on-chain data. The user chose full data collection on every wallet. Following the `tres-data-collection-commit` skill, Claude shows the org, mode and wallets before doing anything:

```
About to trigger a Commit in Tres Finance:

  Org:       Acme Labs
  Mode:      Full data collection (transactions + balances)
  Wallets:   All wallets in the org

Shall I run it now?
```

The user types "go ahead", which counts as approval, as "yes" or "confirm" would. A reply that was not affirmative would have meant "not yet", and Claude would have asked what to change.

Claude runs the `triggerCommit` mutation with `balancesOnly` set to `false` and `internalAccountIds` set to `null`. A balances-only run on chosen wallets would use `true` and an array of wallet IDs. The report reads:

```
✅ Commit triggered successfully.

  Status:    true
  Message:   Commit triggered
  Commit ID: c93a6d31-2f98-4eae-859f-80b010048fbd
```

Here `status` is a Boolean, and `true` means the commit was accepted and enqueued; `false` would mean the trigger itself failed. The `message` is a short human-readable string, and `commitId` is a UUID for referring to this run later.

Collection has not finished at this point, because the mutation enqueues the job without waiting for it. The skill says balances typically appear within a few minutes, while full collection can take longer depending on history length and the number of wallets. The user or another skill can check status later with the `commitId`.

Claude closes by suggesting validation of the balances against DeBank as the next onboarding step. It does not launch that skill itself: the data may not be ready yet, so the user must opt in.